According to audit-xls, the spreadsheet-auditing skill in the earnings-reviewer agent plugin of Anthropic's GitHub repository anthropics/financial-services, hardcoded overrides cause more silent bugs in spreadsheet models than anything else. The skill's wording is "Hardcoded overrides are the #1 source of silent bugs", and it accordingly instructs Claude to "search aggressively" for them during an audit.